**I've used the Claude VS Code extension for a while and I like staying in Auto mode. Can I keep it and still approve each terminal lookup myself, or shut off just the terminal part?**

Both are possible through permission rules, as Anthropic's Claude changelog described on December 13, 2026. You can have Claude ask for your approval before each lookup of recent terminal commands or open tabs in any mode. That includes Auto, Plan, and Bypass permissions mode, where Claude otherwise might not ask. Permission rules can also turn access off entirely: for your recent terminal commands, for your open tabs, or for both. Turning off only terminal access is one of those choices.